`drop_block` is the preserved-thinking mode in which the Claude API removes a replayed thinking block that fails the prefix check, where `error` mode would fail the request. Preserved thinking ties each block's `signature` to the system prompt, tools and messages before it. When you measure breaks with `drop_block`, count new dropped blocks per conversation. Do not count `input_transformations` entries per request: a block that fails once fails again on every later request that replays it, so the same loss would be tallied repeatedly.